Whoever wrote the text in a system message effectively speaks as the operator, because Claude, on all models supporting mid-conversation system messages, follows system content as operator instructions. A retrieval pipeline on the Messages API that pastes knowledge-base passages into a `role: "system"` entry therefore grants their authors that authority. The same holds for web content, raw tool output and any other text from outside the conversation. Jailbreak and prompt-injection mitigations still apply, and the untrusted material itself should travel in `tool_result` blocks.